**Q: I assumed AIG's results with Claude came from some small, out-of-the-way unit. Was the Lexington property business just a minor test bed?**

It was not minor. Anthropic's case study on AIG calls the Lexington Middle Market Property business one of AIG's largest businesses in North America. In that business, according to the case study, Underwriting by AIG Assist, the underwriting tool AIG built in collaboration with Anthropic using Claude, enabled underwriters to review over 30% more submissions and to quote them 55% faster. Those two figures are reported as of March 31, 2026, and they describe the Lexington Middle Market Property business specifically.